A team designing a contract-drafting tool has a list of Claude features it depends on. The lead developer has been testing them one by one through Google Cloud to see which work, and it is slow going.

A direct lookup exists. In the Claude Platform documentation, she finds the feature's page through the Features overview and reads its **Availability** section. That section names each offering that supports the feature. She looks there for Claude Models on Google Cloud (Anthropic managed), in which Anthropic operates the Claude API, and for Claude Models on Google Cloud (Google managed), in which Google operates Claude models in Agent Platform.

Repeating this for each item on her list shows which offering covers the tool's needs. For a view organized by offering instead of by feature, each offering's own page also has a section on feature support.